`artifact_motion_record_enabled` is a Claude Compliance API update type. It records a change to the organization setting that lets members record their screen, camera and microphone and add the recording to a Motion piece. The endpoint `GET /v1/compliance/activities` returns it in the `updates` array of a `ClaudeOrganizationSettingsUpdated` activity. Its `current_value` and `previous_value` fields are optional and hold a boolean or null.

```json
{
  "type": "artifact_motion_record_enabled",
  "current_value": false,
  "previous_value": true
}
```